**Can a sandbox send data out despite a network policy?**

It might, on Kubernetes deployments of self-hosted Claude Managed Agents. With certain network plugins, policy rules aren't applied to pings, and a sandbox could use them to carry data outward. While preparing for 0.20.0, confirm that ping traffic is blocked. A separate review covers credentials: because releases before this one could have exposed some, determine which secrets need replacement.